**Check trust policy** is a tool for AWS role connections in Claude Tag's Federated agent access. It appears in the role's row of the **Cloud roles** table. You paste in a trust policy, and it checks that policy against the token format of that connection. The check runs in your browser and makes no change to the connection.